**How to write an accurate data handling summary for Claude's memory tool**

The memory tool lets Claude save and retrieve files under `/memories` across conversations, with the application executing each operation. A short description of its data handling needs four parts, and dropping a qualifier from any of them makes the description wrong.

1. **State the scope first.** The status applies to the Messages API endpoint `/v1/messages` with the `memory` tool. It is the only endpoint listed as applicable, so name it and add no others.

2. **Give both statuses.** The tool is eligible for zero data retention (ZDR) and eligible for HIPAA. The two hold together, so an application that has to satisfy both is able to use the tool. Tie the HIPAA statement to the scope from step 1.

3. **Keep the ZDR exception attached.** Restrictions apply to the models designated as Covered Models. Anyone planning to rely on ZDR should confirm beforehand whether the model in use is one of them. The tool being available on every Claude model does not replace this check.

4. **Say who holds the memory files.** The detail that accompanies the ZDR status is client-side memory storage, with retention under the developer's control. How long a memory file exists depends on the application; one recommended practice is to periodically delete files that have not been accessed in a long time.

A finished summary might read:

> On `/v1/messages` with the `memory` tool, Claude's memory tool is HIPAA eligible and ZDR eligible, with ZDR restrictions for Covered Models. Memory is stored client-side, and we control its retention.